Two partners own a bakery in Denver. One uses Claude in a browser at the shop, and the other uses it on desktop at home under a different plan. Before they hand any bookkeeping to Claude, they want to know whether both of them can use it, or whether one has to change plans.

Neither does. Anthropic's Claude changelog says of the Intuit QuickBooks plugin, which categorizes transactions, reconciles accounts, and manages bills in QuickBooks: "It's available on all plans in the US, on web and desktop." The plan makes no difference, since all plans are included. The stated conditions are place and platform: availability is given for the US, and for web and desktop. Both partners meet them. To add the plugin, a user goes to Plugins, searches for QuickBooks, selects Intuit QuickBooks, and clicks Add.